An inbox cleanup prompt for Claude in Chrome works from three parts. The first names what to flag: promotional emails from retailers and brands, newsletters not opened in 3+ months, automated notifications such as delivered shipping updates or expired calendar reminders, and marketing emails from SaaS products. The second names what to leave alone: emails from actual people, anything with attachments, and anything from the user's company domain. The third sets the output, for example: "Show me the list organized by sender so I can review before deleting."